The normalization pass of `/tabular-review`, a skill in Anthropic's corporate-legal plugin that builds one table row per document, looks for clusters in `classify` columns, which are columns answered from a list of options. The skill gives two illustrations. If 180 documents say `consent_required` and 20 say `consent_not_unreasonably_withheld`, the split is probably real. If 195 say `consent_required` and 5 say `freely_assignable`, Claude is told to look at the 5, since they are either genuinely different or misclassified.